A trial manager takes a call from a former participant who became ill two weeks after leaving the study, and needs to know whether the team still records it. The customizable example text in section 8.3.4 of the clinical trial protocol template, part of the clinical-trial-protocol skill in Anthropic's anthropics/healthcare repository, sets the window. A designated role or named person records all reportable events with start dates any time after informed consent is obtained until 7 days (non-serious adverse events) or 30 days (serious adverse events) after the last day of study participation.

Under that wording, an event starting two weeks out falls inside the window if it is serious and outside it if it is not. The same text has the investigator ask at each study visit about adverse events and serious adverse events since the last visit. Events are followed for outcome information until resolution or stabilization.